**Setup: one cache breakpoint on my system prompt, another on the user turn right before a `clear_at` reminder. Next request, the reminder clears. Which breakpoints still hit?**

Both of them. A turn-scoped system message (`clear_at: "next_user_message"`, a Claude Messages API beta under `mid-conversation-system-clear-at-2026-08-21`) stops rendering when a later user message is appended, but the prompt cache before it stays intact. On that request, a breakpoint on the turn the reminder followed still matches, and so does any earlier one.

Picture the order: user turn A with the breakpoint, the reminder, assistant turn B, new user message C. On the request that adds C, the cache matches through A. Only B, the one assistant turn between the cleared reminder and C, is reprocessed. Keep the cleared reminder in the array unchanged.